Accuracy rising from 18% to 97%, with costs down 86%, describes what happened to sales-lead validation and enrichment at one U.S. broadband provider after it brought in Claude. That provider was Cox Communications, and the figures come from the June 29, 2026 Claude customer case study about the company. Sellers there also saw pre-call prep, once a matter of hours, take minutes.